**A "view attachment" button that only works sometimes**

In a fitness-studio dashboard, owners send Claude attendance data and get charts back. Clicking a chart saves it, while clicking the owner's own data file shows a 400 error.

The Files API allows downloads only for files created by skills or the code execution tool, which runs code in a sandboxed container. Files that the app uploads have `"downloadable": false` in their metadata, and a download attempt returns a 400 error. Generated files show `"downloadable": true` and can be fetched with the Python SDK:

```python
file_content = client.files.download(file_id)

file_content.write_to_file("downloaded_file.txt")
```

The dashboard should read `downloadable` from each file's metadata before offering the button. To show owners their originals, it needs its own copy, because Anthropic's storage won't return uploads.